**My EFS attach payload sets only `safeguards_storage`. A teammate says it needs `human_review` too. Is that right?**

Your teammate is correct. When you attach a customer-owned bucket through the Admin API for Enterprise Frontier Safeguards (EFS, beta), the attach alone doesn't turn Anthropic Human Review off. Set it to type `disabled` in the same workspace update request, as this Python argument does:

```python
inference_data_privacy={
    "safeguards_storage": {
        "type": "external",
        "external_storage_id": "estrg_01SDCCSbTxrXDpWc1phhtcfK",
    },
    "human_review": {"type": "disabled"},
},
```

That addition is the fix when `error.details.error_code` is `human_review_on_with_external_storage`. A different code, `approval_required`, means that you need Anthropic's approval to turn Anthropic Human Review off. Turning it off can take up to 2 hours.